**Q: The rule I heard was "Claude 4.5 and earlier take prefills," so Claude Sonnet 4.5 must be a safe pick for that, right?**

That rule has a condition attached. On the Messages API, a prefill (your own `assistant` message placed last in `messages`) works on Claude 4.5 and earlier models only while the model isn't retired on your platform. Once a model is retired there, all requests to it fail, with or without a prefill.

Claude Sonnet 4.5 is retired on Anthropic-operated platforms, so it won't serve you there. Claude Opus 4.5 is deprecated on those same platforms. Partner-operated platforms decide their own retirement schedules, which means you need to check the model's status on the platform that you actually call.